The Zoom plugin's Flutter Video SDK guidance, part of the partner-built plugin in the anthropics/knowledge-work-plugins repository, recommends keeping one code path for refreshing the participant list. The stated reason is to avoid state drift. In the same rendering pattern, the list is refreshed when the `onUserJoin` and `onUserLeave` events arrive.